A wedding planner hired many independent florists, musicians and assistants last year, and she cannot remember which of them handed in tax paperwork. Her books are in Xero. The tax-season-organizer skill in Anthropic's small-business plugin answers this in year-end mode, which gathers contractor payments for 1099s. For each Xero contact, the skill captures four things: the name, whether a tax ID is present, the total paid and the payment dates. Xero's contact record holds a tax number field, and the skill uses that field as the W-9 signal. An empty field is treated as no W-9 on file. In the skill's sample output, such a contact appears as "no tax ID — collect W-9". From there, the aggregation, threshold and W-9 logic is the same as for every other data source.